"Will it be able to read my drafts?" Tomás, a grant writer at a nonprofit on a Claude Team plan, keeps months of proposal work in Claude projects. He is hesitating over a note-taking app's button that offers to log him in with his Claude account, and he has considered making a separate login to keep the drafts out of reach.

He doesn't need that workaround for this reason. With signing in to other apps with Claude, a beta feature on Team and Enterprise plans, the app doesn't get his chats, projects, files, or memory. What it does get is an ID, when and how he last logged in to Claude, and his name and email address if it asks. His proposal drafts stay out of what the app receives.